**New to Claude Code. I've been hand-editing a file that Claude also worked on. If I restore code from the rewind menu, are my own edits safe?**

They may not be. If Claude used its file editing tools on that file in your conversation, restoring code can discard changes made to it after the checkpoint you select, whether you made them or another session did. A checkpoint is the restore point that `/rewind` returns files to.

Protect your work first: commit the file or make a copy of it yourself, then restore. Files that Claude's file editing tools didn't touch stay as they are, so your edits to those files are unaffected.